Jonas has several versions of the same memory in front of him and must work out which one reflects what is stored now. He looks through the versions for a marker saying "latest" and finds none.

Memory versions don't have a flag that marks the latest one. The answer is on the memory itself. Each item returned by the `anthropic_beta_memories` data source in the Anthropic Terraform provider (public beta) has a `memory_version_id` attribute, the ID of the memory version that holds the memory's current content. These IDs take the form `memver_...`.

```hcl
data "anthropic_beta_memories" "store" {
  memory_store_id = "memstore_..."
}
```

Jonas finds his memory in `items`, reads its `memory_version_id`, and compares the IDs of his versions with that field. The version whose ID matches is the one holding the current content.